# Four misconceptions about on-demand compaction

Each belief below leads to a bug in harnesses that use the Claude API's on-demand compaction (beta `compact-2026-09-04`), in which a request with the `compaction` field returns one signed `compaction` block summarizing the messages it carried.

**"If I left something in by mistake, the API will tell me."** Summarized messages that are sent again after the block can go through with no error. The model then gets the same material in two versions, the summary followed by the verbatim text. On a model with preserved thinking (replayed thinking is checked against the conversation that preceded it), the thinking within those messages and after them turns invalid. Removing them is the client's job.

**"Summaries stack up like chapters."** A request with two or more `compaction` blocks returns a 400. One block is the limit, and once adopted it occupies the first position in every subsequent request.

**"The effort level I raised earlier is still active."** If the message that set a per-message effort level was among those summarized, the setting is gone. Turns run at the request's top-level `output_config.effort`, or at the model's default if that field is unset, and stay there until a later message sets a level.

**"Those messages are about to be discarded, so I can tidy them."** While the summary is being written, the conversation continues against the full history, and trimming an old tool result may look harmless. It isn't. Nothing ahead of the block is sent after the swap, but the turns kept after it are still checked against the summarized messages in the state they had when the compaction request was sent. Leave them untouched from that moment.